A knowledge management director watches a Claude pilot spread from one practice group to several. She pictures each lawyer installing a different set of add-ons and asks IT whether the choices can be made once for everyone.

They can, according to Anthropic's Claude for legal adoption roadmap. To set firm-wide policies and guardrails, plugins, skills, and connectors can be provisioned through admin-managed marketplaces in both Claude.ai and Claude Cowork rather than installed per user. This gives IT a single place to control two things: which workflows are available, and which approval steps are required before output moves downstream. The roadmap uses the same mechanism in its Scale phase, when plugins and skills that worked during the pilot are rolled out to more teams across the legal department or firm.